The Zoho Payroll MCP connector, a listing on Claude's marketplace that lets AI assistants manage payroll using natural language, shows four tools on its page. Each name begins with the prefix ZohoMCP_:

```
ZohoMCP_executeTool
ZohoMCP_getFeatures
ZohoMCP_getSchema
ZohoMCP_listTools
```

The listing gives these four names in this order under its Tools heading.